**Why is `organization_installation_preference` null on half the plugins in my report? I figured every plugin has an org-wide setting.**

Only organization-owned plugins do. In the Claude Enterprise Plugins API, check `owner` first. It takes one of two shapes:

```json
{"type": "organization"}
```

```json
{"type": "user", "user_id": "user_..."}
```

The second shape marks a plugin in a member's personal marketplace. For those member-owned plugins, `organization_installation_preference` and `organization_installation_preference_inherited` are both `null`.

For an organization-owned plugin, the first field holds the organization-wide installation value, such as `not_available` or `required`, and the second says whether that value comes from the marketplace's default. To leave personal plugins out of the report, filter `GET /v1/organizations/plugins` with `owner_type=organization`.